In a multi-identity Terraform configuration for the Claude API, the Anthropic provider may error out ahead of planning or applying right after you log in to another organization's profile, as with `ant auth login --profile research`. Each login activates its profile, and the block that sets no `profile` picks it up unless an environment variable ranks earlier in the lookup order. That block's `organization_id` and the profile's organization then differ. Restoring the earlier profile takes `ant profile activate default`.